Kwame maintains internal tools at a hospital supplier. With the company proxy configured, Claude Code's requests to a few in-house hosts fail, because those hosts should be reached directly. His workaround is to unset the proxy whenever he needs them.

The `NO_PROXY` environment variable removes that chore: Claude Code bypasses the proxy for requests that match its entries. The list can be separated by spaces or by commas, and a lone `*` bypasses the proxy for every request.

```bash
# Space-separated
export NO_PROXY="localhost 192.168.1.1 example.com .example.com"

# Comma-separated
export NO_PROXY="localhost,192.168.1.1,example.com,.example.com"

# Bypass the proxy for all requests
export NO_PROXY="*"
```

Kwame lists his internal hosts in either format and keeps the proxy set. He exports the variable before launching Claude Code, which reads shell variables once at startup.